Kenji, an IT generalist at a small law office, wants a working starting point for receiving Zoom meeting events as they happen, and he needs to know which libraries and settings to prepare.

The partner-built Zoom plugin in Anthropic's knowledge-work-plugins repository includes a complete JavaScript example in its WebSocket connection reference: a class named `ZoomWebSocketClient`. It depends on two packages, `ws` for the socket and `axios` for the token request. It takes four configuration values, each read from an environment variable:

```javascript
const WebSocket = require('ws');
const axios = require('axios');

const client = new ZoomWebSocketClient({
  accountId: process.env.ZOOM_ACCOUNT_ID,
  clientId: process.env.ZOOM_CLIENT_ID,
  clientSecret: process.env.ZOOM_CLIENT_SECRET,
  subscriptionId: process.env.ZOOM_SUBSCRIPTION_ID
});
```

The account ID, client ID and client secret are used to obtain a Server-to-Server OAuth access token. The subscription ID is the WebSocket subscription ID from Marketplace and goes into the connection URL.